**Q: I'd like to link our team's notes to a skill in claude-code-playground. Can I count on it staying in that repo?**

Not with certainty. Skills in the `skills/` directory of anthropics/claude-code-playground are shared as-is, and the directory's README says they may later move to one of two other GitHub repositories. One is anthropics/skills, which holds the official example skills and the Agent Skills spec. The other is anthropics/claude-plugins-official, which holds installable plugins. The README's wording is "may move to one of those repositories later," so a move is a possibility rather than a commitment. Keep in mind too that the playground, maintained by the Anthropic DevRel team, offers no support and no guarantee that its entries still work.